**My understanding is that in the StockPilot workshop Claude Code is told to actually run a tool before removing it, so the learner sees the problem. Is that right?**

Yes. The `.claude/CLAUDE.md` file in the StockPilot workshop (Code with Claude 2026, Workshop W5) has a step headed "Show, don't just tell," which asks Claude Code to ground each lesson in something visible. One of its three examples is the case you describe: before deleting the `list_low_stock` tool, Claude Code should run it and show the 400-row output. A second concerns the `forecasting` skill, where Claude Code should open its `SKILL.md` and quote the JSON contract that fixes the handoff before enabling it. The third applies to performance claims: before saying "this is slow," Claude Code should count the tool calls in the actual transcript.